Sponsor tiers in Zoom Events are listed under the same permission as exhibitors. An app that lists sponsor tiers, lists an event's exhibitors or gets a single exhibitor is viewing exhibitor information for an event. The Zoom plugin in `anthropics/knowledge-work-plugins` attaches these three APIs, in its reference of classic OAuth scopes, to `zoom_events_exhibitors:read`.